When every request can be understood in isolation, because the sender includes the relevant session state and the receiver is not allowed to hold session state from earlier requests, the protocol is stateless. That is Wikipedia's definition of a stateless protocol. It is also the meaning of protocol-level statelessness adopted for the Model Context Protocol (MCP) in SEP-2575, the Final-status proposal created on 2025-06-18 to make MCP stateless by default.